How to list, create and search Zoom users is a common cluster of forum questions. One example file was written with those questions as its target, and it names four tasks: deactivating or deleting users, changing a user's type or license, creating users, and listing users with pagination. That file is "User Management (Create/List/Update)", found at partner-built/zoom-plugin/skills/rest-api/examples/user-management.md in Anthropic's knowledge-work-plugins repository on GitHub, inside the rest-api skill of the partner-built Zoom plugin for Claude.